# Troubleshooting: Wrong Status Codes from an MCP Server That Uses Token Introspection

These entries apply to Model Context Protocol (MCP) servers that validate opaque access tokens by calling the authorization server's introspection endpoint (RFC 7662).

**Users are sent to sign in again whenever the authorization server has trouble.**
The MCP server is probably answering `401` when introspection fails, and a `401` makes the client sign the user in again. An unreachable endpoint, or one that returns an error, calls for a `5xx` response. With the TypeScript and Python SDKs, the fix goes in the verifier, the code you write to validate tokens. In TypeScript, throw an error that isn't an `OAuthError`. In Python, raise an exception instead of returning `None`. The client then receives a `5xx`.

**The introspection endpoint itself returns `401`.**
That status means the authorization server rejected the MCP server's own credentials. Treat it like any other introspection error and answer the client with a `5xx`.

**Valid tokens come back as inactive, with no error.**
Check the MCP server's standing at the authorization server. It needs credentials of its own there, and those credentials need permission to introspect tokens issued for this MCP server. When the permission is absent, the authorization server might report good tokens as inactive.

**A client with too little scope gets `401` and never asks for more.**
The token validation code is rejecting the token because a scope is missing, and rejection produces a `401`. Remove that check and hand the token's `scope` values to the MCP SDK. The SDK responds to a missing scope with a `403` challenge, which lets the client request the scope it lacks.